**Anthropic certifications relevant to the Microsoft 365 connector**

SOC 2 Type II and ISO 27001 are the certifications that Anthropic lists for people assessing the security of Claude's Microsoft 365 connector, the Anthropic-hosted integration that gives Claude access to Outlook, SharePoint, OneDrive, and Teams. The SOC 2 Type II audit is annual. Alongside the two certifications, a DPA is available on Team and Enterprise plans.